Wei's research-assistant prototype pastes whole instruction files into the prompt, header lines included. He wants to pull out a short label and summary for each file and keep the long instructions apart.

The files are Agent Skills `SKILL.md` files, which have two parts: YAML frontmatter between `---` delimiters, and a markdown body after the closing delimiter.

```markdown
---
name: data-analysis
description: Analyze datasets, generate charts, and create summary reports.
---
The instructions for the skill go here.
```

A client parses the file in three steps. It finds the opening `---` at the start of the file and the closing `---` after it. It parses the YAML between them, extracting `name` and `description`, which are required, plus any optional fields. Everything after the closing `---`, trimmed, is the skill's body. Wei's label and summary are `name` and `description`.